**A Claude-made Home Screen widget can only fetch anything while the Claude app is open, right?**

No, the app doesn't need to be open. A Home Screen widget that you asked Claude to make in the mobile app can use a connector or websites, and it can also ask Claude, even when the Claude app is closed. The condition is permission: the widget can do these things only after you allow access. Keep in mind that when the widget asks Claude, the request counts toward your usage limits. These widgets were announced in beta on December 14, 2026, for Pro, Max, and Ultra plans.